`permissions.blockReadsOutsideWorkingDirectories` (Claude Code v2.1.257 or later) refuses file-tool reads outside the working directories, and not every added directory counts as one. Directories added with `--add-dir`, `/add-dir`, or `additionalDirectories` in user or managed settings count. Those added only in repository settings don't: entries in `.claude/settings.json`, and entries in `.claude/settings.local.json` unless git reports that file as untracked. Outside a git repository, or when git tracks the file, `.claude/settings.local.json` is treated as repository settings. Put directories that must stay readable in your user settings.